Rashid oversees a customer call center. His vice president keeps asking two things about each update: whether the numbers are meeting their goals and who is handling the unfinished work.

Two tables in the template of the Operations plugin's status-report skill, in Anthropic's anthropics/knowledge-work-plugins repository, cover those questions. The Key Metrics table lists each KPI (key performance indicator) with its target, its actual value, its trend (up, down or flat) and a green, yellow or red status. The In Progress table lists each item with its owner, status, ETA and notes.

```markdown
| Metric | Target | Actual | Trend | Status |
| Item | Owner | Status | ETA | Notes |
```

Those are the two header rows. Running `/status-report`, Rashid gets a report where each goal sits beside its result and each open item has a named owner and a date.